**The `Stainless-Generated-From` trailer**

`Stainless-Generated-From: <sha>` is a trailer on commits that the generator produced in anthropics/anthropic-sdk-typescript. Hand-written commits have none. The SHA is the generator's own output for that commit, containing no hand-written code. The repository's CLAUDE.md gives these commands to find the latest SHA, fetch it and compare a file:

```sh
git log -1 --grep='^Stainless-Generated-From: ' --format='%(trailers:key=Stainless-Generated-From,valueonly)'
git fetch origin <sha>
git diff <sha> -- <path>
```

Lines appearing only on your side of the diff are hand-written.